A data engineer is scripting a chart of how many checks each skill test passed, along with its time and token use. She needs to know where those numbers sit for a single run.

In the skill-creator skill from Anthropic's claude-plugins-official repository, Benchmark mode produces `benchmark.json`, and each entry in its `runs[]` array keeps these figures in a nested `result` object. The documented fields are `pass_rate`, `passed`, `total`, `time_seconds`, `tokens` and `errors`. The schema's example also shows `failed` and `tool_calls`:

```json
"result": {
  "pass_rate": 0.85,
  "passed": 6,
  "failed": 1,
  "total": 7,
  "time_seconds": 42.5,
  "tokens": 3800,
  "tool_calls": 18,
  "errors": 0
}
```

Her script therefore steps into `result` on every run before reading `pass_rate` or `tokens`, because these values do not belong at the top level of the run.